`ant profile set` edits a setting on a profile, the named record under which the Claude Platform `ant` CLI stores a sign-in. Its form is `ant profile set <key> <value> --profile <name>`: the key comes first, the new value second, and the `--profile` flag picks the profile to change.

```bash
ant profile set workspace_id wrkspc_01... --profile other-ws
```

Here the key is `workspace_id`, the value is the workspace ID `wrkspc_01...`, and the profile is `other-ws`.